# How to make a model choice persist in Claude Code

Picking a model with `/model <name>`, or pressing `Enter` on a row in the `/model` picker, does two things in Claude Code. It switches the running session, and it writes the pick as your default to the user settings file, `~/.claude/settings.json`. The second step can fail while the first succeeds.

**1. Read the notice after switching.** A failed write looks like this:

```text
Set model to Fable 5.1 for this session only · couldn't save it as your default: ~/.claude/settings.json can't be written (EROFS)
```

Here the current session runs on Fable 5.1, but the default is unchanged, so the next session starts on the old value.

**2. If the reason is `can't be written (<code>)`,** the parentheses hold the operating system's error code. `EROFS` appears when the file, or the file it links to, is on a filesystem that refuses writes. Make the file writable and switch again. When another tool generates the file, set the `model` key in that tool instead.

**3. If the reason is `isn't valid JSON`,** the file on disk doesn't parse. Claude Code leaves it as it is, because it won't overwrite content it can't read back. Correct the syntax error, then switch again.

**4. If the notice ends with `couldn't confirm it was saved as your default (~/.claude/settings.json is still being written)`,** the outcome is open. Three seconds passed without the write finishing, and it carries on in the background, so the default may still be saved. Look at which model your next session starts on, or run `/model <name>` once more.